Suppose a service repeatedly queries Claude Managed Agents just to notice when an environment or a memory store goes through a lifecycle change. A release on July 22, 2026, gave that service a way to stop asking and be notified. Seven event types were added in all, three for memory stores (`memory_store.*`) and four for environments (`environment.*`), and they are delivered as Managed Agents webhooks.